**Choosing what survives summarization in Claude Code**

If certain material should be kept when Claude Code summarizes a conversation, there are two places to say so. One is the CLAUDE.md file in the project root, where text like this shapes compaction (the summarizing step):

```markdown
# Compact instructions

When you are using compact, please focus on test output and code changes
```

The other is the command itself. Writing the priorities directly after `/compact`, as in `/compact Focus on code samples and API usage`, tells Claude what to preserve during that summarization.